Dropping a single slow job while the user keeps chatting differs from closing the whole session. In the ongoing chat, the application's next request to the Claude Messages API includes the block that ends the job's call. In the closed session, the block simply sits in the stored `messages`, with no request made for it, until the conversation is sent again and it takes effect. Either way, the block is a `failed` `tool_result` for an async tool call that had been marked `"running"`.